Setting `supplier: oauth_exchange` under `inference.credentials` prepares a self-hosted Claude Managed Agents server for a model gateway that takes short-lived tokens. A model gateway is a service that you run and that receives the server's model calls. For each token, the server first calls an HTTP callback that you build. The callback returns an assertion, a signed statement that is usually a JSON Web Token (JWT). The server then presents the assertion to your OAuth token endpoint, and the access token that it receives in return is what it sends to the gateway.

```yaml
inference:
  credentials:
    supplier: oauth_exchange
```